Mei's nightly backup job unzips every download, and it crashes on some of them with "not a ZIP file", even though each request asked for an archive.

The job calls the Compliance API's Download Code Artifact Content endpoint, `GET /v1/compliance/apps/code/artifacts/{artifact_id}/content`, with `multi_file_format=zip`. For an Artifact that is neither a Claude Doc nor a Claude Sheet, that setting produces a ZIP archive when the latest version has more than one file. The archive then carries the version's files plus an index called `files.json`. In other cases the latest version can still arrive as a single file.

Mei's fix is to read the `Content-Disposition` header before unzipping. A file name ending in `.zip` means an archive. Otherwise the name is `{artifact_id}.txt`, whatever the content is, and the job should save the body as it came.